Adding call time to model request time can count the same moments twice in a trace from a Claude Managed Agents session with async tools (beta header `managed-agents-2026-04-01`). A call may be running during an interval that a model request also occupies. What allows this is a property of the OpenTelemetry span of a call that the API runs: it can overlap model requests. Code that analyzes these traces should allow for the overlap and shouldn't assume that the two always alternate.